Amara writes wedding speeches as a freelancer, pays for Claude Pro, and keeps her client mail in Outlook.com. She wants Claude to pull details from those messages. When she tries to link her Microsoft account, no prompt appears asking which type of account she has.

The feature she needs is Claude's Microsoft 365 connector. On Free, Pro, Max, and Ultra plans it can connect a personal Microsoft account, which covers Outlook and OneDrive. If someone on one of those plans has a personal account and isn't asked which account to connect, there are two things to look at. First, they should make sure they're using Claude on the web. Second, Microsoft 365 may already be connected. Amara opens Claude on the web and looks at her connectors at claude.ai/customize/connectors/yours to see whether an earlier connection is in place.